**`context_management.original_input_tokens` next to `input_tokens`**

`context_management.original_input_tokens` gives the original token count of a prompt, and `input_tokens` gives the current one. Both come back from the Anthropic Python SDK's token counting call when it includes the beta header and edit for threshold compaction, the Claude API's beta automatic summarization. The call applies existing `compaction` blocks and starts no new compaction.

```python
count_response = client.beta.messages.count_tokens(
    betas=["compact-2026-01-12"],
    model="claude-opus-5-6",
    messages=messages,
    context_management={"edits": [{"type": "compact_20260112"}]},
)
current = count_response.input_tokens
original = count_response.context_management.original_input_tokens
```